# Self-test: Compliance API rate limits

These exercises concern the Claude Platform Compliance API, whose shared limit is 600 requests per minute per parent organization.

## Problems

1. A misconfigured worker sends 50 requests with a Claude API key. Another sends 50 with a valid Compliance Access Key that lacks the required scope, none of them to the Security posture endpoint. How much quota is used?
2. The second worker is pointed at Security posture and still lacks scope. What do its 403s cost?
3. One job reads local sessions (run on users' machines) and another reads remote sessions (run in the cloud). Which faces a budget beyond the shared limit?
4. A remote session list call with `order_by=updated_at` succeeds. What do its `anthropic-ratelimit-requests-*` headers describe?
5. Security posture returns a 429. Which limit appears in those headers?

## Answers

1. Fifty units. A Claude API key is neither a Compliance Access Key nor an Admin API key, so those requests fail authentication before the rate limiter, as a missing or unrecognized key would. Each under-scoped request spends one unit before its 403.
2. Nothing, because Security posture checks scope ahead of the rate limit.
3. The remote job. Remote session endpoints carry a second request budget keyed to the parent organization, whereas local session endpoints count against the shared limit alone.
4. Having cleared the shared limit, the call also counted against a lower limit for that order. The headers show whichever of the two has fewer requests left. Had one refused the call, they would show that one.
5. The limit that refused the request, either the shared one or the endpoint's own lower limit. When neither limit refuses a request, the headers show whichever is closer to running out.